**Getting started in Python: where do context edits go in the request, and which Claude model do I need?**

Any supported Claude model works, including `claude-sonnet-5-6`, `claude-haiku-5-5`, `claude-fable-5-2` and `claude-opus-5-6`. Context editing, which clears selected content from a growing conversation, is in beta, so in the Python SDK you call `client.beta.messages.create` and pass the beta name in `betas`. The edits themselves are entries in the `edits` array inside the `context_management` parameter:

```python
client = anthropic.Anthropic()

response = client.beta.messages.create(
    model="claude-sonnet-5-6",
    max_tokens=4096,
    messages=[{"role": "user", "content": "Find recent news on battery recycling"}],
    tools=[{"type": "web_search_20250305", "name": "web_search"}],
    betas=["context-management-2025-06-27"],
    context_management={"edits": [{"type": "clear_tool_uses_20250919"}]},
)
```

Each entry names a strategy in `type`: `clear_tool_uses_20250919` for tool results or `clear_thinking_20251015` for thinking blocks.